**Q: My notes say to use `isDxtEnabled` and `isDxtSignatureRequired` to control extensions in Claude Desktop. Are those still the right names?**

Those are the old names, and both keys were renamed. `isDxtEnabled` became `isDesktopExtensionEnabled`, the boolean that allows desktop extensions. `isDxtSignatureRequired` became `isDesktopExtensionSignatureRequired`, the boolean that requires signed extensions. The new names were already part of the baseline Claude Desktop managed configuration listed under v1.3036.0 (2026-04-16). Both are MDM keys, which you deploy through a plist or the registry. They answer different questions: the first decides whether desktop extensions are allowed, and the second decides whether extensions must be signed.